To refresh the token for its royalty-tracking service, a record label's Python job deletes the login that Claude uses in Slack and creates another, then patches the new identifier into two other scripts.

Updating in place avoids the patching. The login is a `bearer` credential (a token sent in an HTTP header) on a Claude Tag Bundle. The Claude Tag API, in beta for Claude Enterprise organizations only, rotates it and keeps its ID:

```python
import os
import anthropic

client = anthropic.Anthropic()
credential_id = "apc_01SvpyRQK3nN6eH9uhRA7n1q"
bundle_id = "capp_011CZkZjLP1cWxj5EtMmdgbq"
secret = os.environ["NEW_ROYALTY_TOKEN"]

credential = client.beta.organization.claude_tag.bundles.credentials.update(
    credential_id,
    bundle_id=bundle_id,
    auth={
        "type": "bearer",
        "headers": [{"name": "Authorization", "value": f"Bearer {secret}"}],
    },
)

print(credential.id)
```

The printed `id` matches `credential_id`. Check the credential's hosts and settings beforehand, include every header it needs, and wait a few minutes before revoking the old token at the service.